# Design note: scope of the course MCP chatbot

**Project.** The Python command-line chatbot in the Claude Academy course "Claude with Google Cloud's Vertex AI", which uses the Model Context Protocol (MCP) to give Claude access to documents.

**Starting point.** Learners begin from `cli_project.zip`, where basic chat with Claude is already working. Later lessons layer MCP server capabilities and document management on that base, and the end result is a fully functional chatbot that is aware of its documents.

**Tool surface.** The MCP server, the component that provides tools, gives Claude a pair of them. One reads what a document contains. The other updates what a document contains.

**Storage.** Every document is held in memory, and the reason for this choice is simplicity. The collection includes files like these:

- `document.pdf`
- `spreadsheet.xlsx`
- `report.txt`
- `spec.md`

The read tool and the update tool both operate on this in-memory collection.

**Both sides in one project.** Alongside the MCP server, the project has an MCP client, the component that handles user interactions and communicates with Claude. Having both is unusual. Developers on real-world projects typically write an MCP client or an MCP server, and not the two together. The course builds both purely for education, so that learners can see how the client and the server communicate and work with each other.